A small team adding number-crunching to its product may have no wish to maintain a sandbox for the scripts Claude writes. The Claude API lets that code run in a container hosted by Anthropic, with no client-side execution at all. Inside it, Claude has built-in sub-tools for files and for bash. The team gets this by using the server-side tool named code execution.